A construction company's manager portal shows Claude spending for a hand-picked list of team members. The developer stores each person's ID in a table and worries that moving off the legacy Claude Enterprise reports means rebuilding it.

The table can stay. The legacy reports filter with `user_ids[]`, and the Usage and Cost Analytics API (beta) replaces that parameter with `actor_ids[]`. An actor is the identity that made a request. The new filter takes the same tagged `user_...` IDs, so only the parameter name changes.

In practice, each `user_ids[]` entry in the query string is renamed to `actor_ids[]` with its value untouched, and the request goes to `GET /v1/organizations/analytics/cost` or `GET /v1/organizations/analytics/usage` with the header `anthropic-beta: analytics-usage-cost-2026-08-24`. Adding `group_by[]=actor` gives each listed person separate rows.